**Before anything leaks: an inventory sheet for research preview MCP tunnels**

A Claude Enterprise organization with research preview MCP tunnels can record three things per tunnel ahead of time. An Owner (Owner or Primary Owner) opens each tunnel's page from **Organization settings > Tunnels** in claude.ai.

**1. The banner or token on the page.** The response depends on this, and the **Beta** badge does not decide it. A page that reads "Use connect tokens for this tunnel" or shows a **Beta token** has three leak cases, and you follow all that apply:

- The Beta token could be exposed: rotate it and contact the Anthropic account team.
- A Tunnels API key, cluster, host or Owner's account could be exposed: revoke the active keys first.
- Anything else could be exposed: use the compromise procedure if one of its cases applies, or else the leaked-token procedure.

Mark the tunnels whose banner reads "This is a beta tunnel" separately. When a Tunnels API key could be exposed, those tunnels go through the beta tunnel steps, which archive them permanently, and each tunnel is checked afterward.

**2. The tunnel clients that use each Beta token.** Setup tokens and connect tokens have a **Revoke** action, but a Beta token does not. An Owner rotates it instead, and the rotation disconnects the clients on this list. The Owner also contacts the account team.

**3. The release.** Flag anything before 3.0.0. If such a tunnel says "Use connect tokens for this tunnel" or shows a Beta token and has to be checked, ask your Anthropic account team for the check. Revoke no certificate on it until then.